Franchise owners of a fitness chain each pay for their own Claude usage in a class-scheduling tool, through Linked billing in the Claude Platform OAuth beta. Each gym's process holds that gym's OAuth access token. The developer doesn't manage every launch script, so `ANTHROPIC_API_KEY` could appear there, and some clients would send it instead of the token.

For such a process there is a guard with three parts, all sent on every request:

- the `anthropic-user-profile-id` header
- `billing_policy` with `bill_to: "user_profile"`
- the `user-profiles-billing-2026-10-01` beta header

The guard doesn't stop the key from going out. It limits what can follow: a guarded request that leaves with the API key either fails or bills the customer named in the header. With the profile header alone, or with no guard, Anthropic bills the app's operator.